Command-sourced plugins, which Claude Code installs by running a marketplace-declared command on the user's machine, can be disabled even when no administrator blocked them directly. This happens if the organization restricts hook execution to managed settings with `allowManagedHooksOnly`, because the managed key `disableCommandPluginSources` (Claude Code v2.1.229 or later) follows that setting while unset. Writing `false` for the key allows these plugins explicitly. Passing `disableAllHooks: true` through the Agent SDK's `managedSettings` option is not enough on its own to switch command sources off.